"Are we capped on money or on speed?" asks the treasurer of a genealogy society whose volunteers built a tool that transcribes old parish letters with the Claude API. The developer's answer is that both kinds of cap exist, and each measures something different.

Anthropic limits how much an organization can use the Claude API in order to mitigate misuse and manage capacity. A **spend limit** is the maximum monthly cost that the organization can incur for API usage, which is the treasurer's concern. A **rate limit** is the maximum number of API requests that the organization can make over a defined period of time, which matters when many volunteers upload letters at once.

The developer therefore checks two things when planning a transcription drive: the month's cost against the spend limit, and the pace of requests against the rate limits.